**Since Harvey is sold on the Claude Marketplace, Anthropic vouches for everything on its listing, right?**

No. The Claude Marketplace listing for Harvey says that providers are responsible for their product descriptions and product content, and that Anthropic does not warrant that provider content is accurate, complete, or error-free. Feature claims on the Harvey page are therefore the provider's responsibility. The same notice sets out what you agree to: by purchasing, deploying, accessing, or using Harvey, you agree to comply with the provider's terms of service and with the terms of any applicable open source software licenses bundled with the product. Accessing or using Harvey triggers that agreement, not only buying it.